A wholesale florist checks stock on a dozen growers' ordering portals each morning. Its developer has been patching brittle scripts that break whenever a grower redesigns a page, and she wants a model to do the work inside the webpages instead. The company's Messages API code currently calls Claude Haiku 4.5.

Claude Platform has a tool for tasks inside webpages, called the browser use tool, and its identifier is `browser_toolset_20260801`. The choice of model decides whether she can use it: Claude Haiku 5.5 supports the browser use tool, and Claude Haiku 4.5 doesn't. She therefore has to migrate first, changing the model ID on the Claude API from `claude-haiku-4-5` to `claude-haiku-5-5`, and then build on `browser_toolset_20260801`. The browser tool is separate from `computer_toolset_20260801`, the toolset that Claude Haiku 5.5 uses for computer use.